Long-horizon coding is work where lowering effort costs accuracy, though running tasks at a cheap level and re-running only detected failures at a higher one restores the saving. The size of the tradeoff shows in two Anthropic results. A score of 77.8% fell to 62.7% on an internal agentic-coding benchmark (1 attempt per task). On the SWE-bench Pro subset, about 7 points were lost for about 59% of the cost per task (2 runs each). Both compare `medium` with the default `high` on Claude Sonnet 5.5.